If you want to see your iOS app on screen while Claude works on it, Claude Code Desktop on macOS can put a live stream of the simulated device next to the chat. The app runs in Apple's iOS Simulator, and you can either follow along as Claude tests it or try the screens by hand without stopping Claude. This feature, currently a public beta, is called the iOS Simulator pane.